**Can I just edit the scope on an existing `wag` credential?**

No. On a workload authorization grant credential (beta) in Claude Managed Agents, you can update `display_name` and `metadata`, but everything inside `auth` is fixed, including `scope`, `aud_tenant`, and `mcp_server_url`.

Changing one of those fields means replacing the credential, in this order:

1. Write down the credential's current values.
2. Archive or delete it.
3. Create a new credential with the corrected field.

Don't skip the first step. Once a `wag` credential is archived, its `scope`, `aud_tenant`, and `issuer` carry no value, so you can't read them from the archived credential when you build the replacement.